**Getting flag-style configuration loading from an Agent SDK program**

Claude Code loads a few kinds of `.claude/` configuration from directories passed with `--add-dir`, and a program built on the Agent SDK can get that same treatment without typing the flag. The SDK converts each directory in one option into an `--add-dir` argument. In Python the option is `add_dirs`, and in TypeScript it is `additionalDirectories`. The TypeScript name can mislead, because a settings key called `permissions.additionalDirectories` also exists. Despite the shared name, the SDK option counts as a flag-added directory and qualifies for the loading exceptions.